A request to the Claude API may fail, so a Go program looks at the error before it touches the reply. The basic Go SDK example follows that order. It asks Claude Opus 5.6 a question with a token limit of 16000, written as `Model: "claude-opus-5-6"` and `MaxTokens: 16000`, and it stops through `log.Fatal(err)` when `client.Messages.New` returns a non-nil error.

```go
params := anthropic.MessageNewParams{
    Model:     "claude-opus-5-6",
    MaxTokens: 16000,
    Messages: []anthropic.MessageParam{
        anthropic.NewUserMessage(anthropic.NewTextBlock("Which planet is largest?")),
    },
}
response, err := client.Messages.New(context.Background(), params)
if err != nil {
    log.Fatal(err)
}
// read response.Content here
```